A trivia app generates one-line hints during live quiz rounds, and its developer wants each hint to start without Claude reasoning first. The app calls three models, and one shared request setting doesn't work for all of them.

On Claude Platform, the value that turns thinking off depends on the model. Claude Haiku 5.5 and Claude Opus 5 take `disabled`:

```json
"thinking": {"type": "disabled"}
```

Claude Sonnet 5.5 takes `between_tools` in its place:

```json
"thinking": {"type": "between_tools"}
```

All three models share one limit: thinking can be off only when effort, set with `output_config.effort`, is `high` or lower. The developer therefore stores a thinking type per model and caps effort at `high` for hint requests. A request to any of the three with `xhigh` or `max` effort and thinking off gets a 400 error, fixed by lowering effort to `high` or using adaptive thinking.